Thinking blocks must all be sent back in Messages API conversations with Claude Opus 5.6, and earlier turns must stay unchanged. Check both points when migrating from Claude Opus 5.5, 5, 4.8, 4.7, 4.6, 4.5, 4.1, Claude Sonnet 5.5, or Claude Sonnet 5. One related step holds for any starting model: when a conversation changes models, keep sending its full history.